**Q: One of our federation issuers shows a timestamp in `archived_at`. I thought archiving just hid it from view and our existing rules would carry on working. Is that so?**

No, archiving stops token exchange. In the Claude API (beta organization endpoints), a federation issuer is an external OIDC identity provider that your organization trusts for workload identity federation. The `archived_at` field of the `BetaFederationIssuer` object is either null or a date-time. Once it is set, all workload identity federation rules that reference that issuer reject token exchange, not just some of them. To see who archived it, read `archived_by_actor_id`, which holds the tagged ID (`user_` or `svac_`) of the actor responsible and can be null.